Claude Tag block entries win only within their own precedence level. When Agent Proxy, in an Anthropic-hosted environment, finds a block entry alongside a matching allow entry or Bundle credential at that level, it refuses the request. With just an allow entry or credential there, the request goes through. A wider block does not defeat a narrower allow: a workspace Bundle can block `api.example.com` while a Bundle attached to one of its channels allows it, and that channel keeps access. These domain entries belong to the Claude Tag API, in beta for Claude Enterprise organizations only.